The Compliance API session endpoints, available only to Claude Enterprise organizations, are read-only. Neither local sessions nor remote sessions can be deleted through them. When a remote session is deleted by other means, the remote session endpoints stop returning it, and the Compliance API offers no way to recover its transcript.